**Thirty seconds to stop, three log files to keep**

A 30-second grace period on stop, a log size option of `"10m"` and a log file count of `"3"` apply to two containers in Anthropic's reference Docker Compose deployment of MCP tunnels for Claude Platform, a research preview. Those same two containers restart under the `unless-stopped` policy. In YAML the values appear as `stop_grace_period: 30s`, `max-size: "10m"` and `max-file: "3"` under `logging.options`, and `restart: unless-stopped`. The services that set them are `cloudflared` and `mcp-proxy`.